While tidying a shared HTTP client, a backend developer at a travel company finds a beta header on the call that fetches plugin archives and wonders whether it can go. For the Download Plugin Version Archive endpoint of Anthropic's Plugins API (Claude Enterprise only), `anthropic-beta: ce-plugins-2026-09-01` is accepted but optional. Leaving it in does no harm to acceptance, and taking it out is allowed on one condition: a request that omits it must send the `anthropic-version` header. This request qualifies without the beta header:

```bash
curl https://api.anthropic.com/v1/organizations/plugins/$PLUGIN_ID/versions/$VERSION/content \
    -H 'anthropic-version: 2026-10-21' \
    -H "Authorization: Bearer $ANTHROPIC_API_KEY"
```

The developer can drop the beta header as long as `anthropic-version` stays in the client.